**Where does the full dozen apply for SDK refusal retries?**

*Terse version: which platforms match the Claude API's model support for client-side fallback, and what's on the list?*

Three match it: Claude Models on Google Cloud (Anthropic managed), Claude Models on Google Cloud (Google managed), and Microsoft Foundry (hosted on Anthropic). Together with the Claude API, they support client-side fallback, the SDK middleware that retries a refused request on another model, in beta on the Messages API for these twelve models:

- **Fable:** Claude Fable 5.2, 5.1, and 5
- **Mythos:** Claude Mythos 5.2, 5.1, and 5
- **Opus:** Claude Opus 5.6, 5.5, and 5
- **Sonnet:** Claude Sonnet 5.6 and 5.5
- **Haiku:** Claude Haiku 5.5

Mind the Foundry hosting label: Microsoft Foundry (hosted on Azure) has a shorter list of five models.